**Vocabulary, misconceptions, look-fors and the observation template in ELA lessons**

`shared.vocabulary`, `shared.misconceptions` and `shared.look_fors` are three `lesson.json` keys that the ELA mapping of Anthropic's `k12-lesson-plan-creation` skill does not define itself. They follow the schema in another of the skill's files, and the observation template borrows its layout from the math reference:

```
shared.vocabulary, shared.misconceptions, shared.look_fors  ->  references/lesson-json.md
Observation template layout                                 ->  references/math.md
```

An ELA observation template therefore matches the math layout.